An IT administrator at a furniture manufacturer is tired of handing out the same secret key to each developer who builds on Claude in Microsoft Azure. He would like the apps to sign in with the Microsoft identity system instead.

The Anthropic SDK for Microsoft Foundry (`@anthropic-ai/foundry-sdk`), a TypeScript library for the Claude API via Microsoft Azure AI Foundry, allows this. For enhanced security, it supports Azure AD (Microsoft Entra) authentication in place of an API key. Developers pass an `azureADTokenProvider` to the `AnthropicFoundry` constructor where `apiKey` would otherwise go, and keep `resource`, the Foundry resource name.

```ts
import { AnthropicFoundry } from '@anthropic-ai/foundry-sdk';
import { getBearerTokenProvider, DefaultAzureCredential } from '@azure/identity';

const azureADTokenProvider = getBearerTokenProvider(
  new DefaultAzureCredential(),
  'https://ai.azure.com/.default',
);

const client = new AnthropicFoundry({
  azureADTokenProvider,
  resource: 'example-resource',
});
```